"Where does someone like me learn this without paying for a course?" asks the owner of a two-location bakery, who wants AI help with running the shops and hopes to open a third.

Anthropic addressed owners like him in an announcement titled "Claude for Small Business launches new workflows, integrations, and training programs." It said it was releasing new Claude for Small Business workflows and integrations to help owners run and grow their business. In the same announcement, Anthropic said it was kicking off the next leg of its Claude SMB tour, with free partner webinars and community-run workshops. Those webinars and workshops are the training side of the news. Lina Ochman, Head of U.S. SMB at Anthropic, also shared what she learned on the tour in "What 1,000 small business owners taught us about AI."